**Setup steps for Salesforce in Claude? Can I do it alone?**

An admin has to act first. The claude.com changelog describes the order this way: your admin connects Salesforce for your organization, and after that you add the Salesforce in Claude plugin yourself from Customize > Plugins. You then sign in with your own Salesforce account. The work is split between two roles, with the admin handling the organization-level connection and each user handling the plugin install and personal sign-in. The plugin is offered on Claude Team and Enterprise plans.